The `api.wif.*` values in the Anthropic Helm chart for MCP tunnels (research preview on Claude Platform, chart version 2.1.0) configure Workload Identity Federation. They include `federationRuleId` and `organizationId`. These are identifiers, not secrets, so their storage in Helm release-history Secrets poses no risk. The sensitive data at rest sits in the `mcp-tunnel` Secret that the chart's setup component creates: the tunnel token and TLS private keys. An organization's standard practices for protecting Kubernetes Secrets should be applied to that namespace.